A marketing agency has a chat bot for operations tasks, and a manager wants a command that gives one copywriter a $750 monthly Claude allowance during a product launch. The developer needs to know how to name the person and how to write the dollar figure.

For a Claude Enterprise organization, the Spend Limits API sets a per-user override, a spend limit for one member. The Python SDK call takes a user scope and an amount:

```python
client = anthropic.Anthropic()

spend_limit = client.beta.organization.spend_limits.set(
    scope={"type": "user", "user_id": "user_01AbCdEfGh"}, amount="75000"
)
```

`amount` is a string in minor units of the organization's billing currency, which means cents for USD. `"75000"` is $750.00, while `"750"` would be only $7.50, so the bot has to convert the manager's dollars first. The call requires an Enterprise Admin API key with the `write:spend_limits` scope.